**Troubleshooting MCP servers in Claude Code 2.1.281**

These entries cover Model Context Protocol (MCP) behavior that Claude Code added or changed in version 2.1.281, released on September 23, 2026.

**Symptom: a server listed in a plugin's `.mcp.json` never shows up.**
An entry can be dropped silently when the plugin loads. Run `claude plugin validate`, which gained MCP server checks in this release. It reported three kinds of problem: `.mcp.json` entries that would be silently dropped at load, `${user_config.*}` references that were never declared, and insecure URLs.

**Symptom: a resource is missing from @-mention suggestions.**
Check whether it is an MCP Apps UI resource. The release changed both MCP resource lists, the resource list tool and the @-mention suggestions, to skip those resources. The resource was not made unreachable, because reading it by its URI still worked.

**Symptom: a server cannot start its browser-based flow.**
The feature involved is URL-mode elicitation, through which an MCP server asks Claude Code to open a flow in the browser. Version 2.1.281 added it on 2026-07-28 protocol connections, so confirm the protocol version of the connection, and confirm the installed Claude Code version with `claude --version`.

**Symptom: the browser flow opened, but Claude Code shows no waiting dialog.**
This can be the intended behavior. When the server had no way to confirm that the flow was complete, the release left no waiting dialog on screen.